To see which flags the Claude Code Remote Control server accepts without leaving the terminal, add `--help` after the subcommand, as in `claude remote-control --help`. Remote Control lets you continue local sessions from a phone, tablet, or browser. If you get an error where you expected the list, check your version and login: releases earlier than v2.1.302 showed an error when no eligible sign-in was present.